**Standing rules for reviews and research in Claude Code**

Suppose a project wants each code review handled by a read-only subagent (a separate Claude instance with its own context), wants architecture questions to trigger research first, and wants teammates to see identical behavior from one session to the next. Anthropic's Claude Code subagents guide, dated April 7, 2026, treats needs like these (always read-only reviews, project-specific research patterns, consistent behavior) as the signs that subagent instructions belong in the project's CLAUDE.md file.